The `read:project_tags` scope is what an Admin API key needs in order to call Get Project Tags (`GET /v1/organizations/apps/projects/{claude_project_id}/tags`) in the Claude Admin API. The accepted credential is an organization-level Admin API key that carries this scope. Get Project Tags belongs to the project tags beta, which is open to eligible Claude Enterprise organizations.